**`BetaAnalyticsSingleDayActivitySummary`**

`BetaAnalyticsSingleDayActivitySummary` is an object in the Claude API's beta organization Analytics API. The reference defines it as the "Per-day entry in the /summaries response." Each object of this type therefore corresponds to a single day within what /summaries returns, which matches the words "Single Day" in its name.